`smart-classifier.ts` is an example listener, an event-driven TypeScript script, in the email-agent demo of Anthropic's claude-agent-sdk-demos repository. Under the id `smart_classifier` and the name "AI Email Classifier", it uses Claude to classify and categorize each incoming email. The prompt it sends includes the sender, the subject and only the first 500 characters of the body, cut with `email.body.substring(0, 500)`.

```typescript
export const config: ListenerConfig = {
  id: "smart_classifier",
  name: "AI Email Classifier",
  description: "Uses Claude to classify and categorize emails intelligently",
  enabled: true,
  event: "email_received"
};
```